**Separate filesystems, shared store**

Two sessions running in a cloud environment have no filesystem state in common, since each is placed in a Linux container isolated from the other. They do have something in common if both attach the same memory store, which is then shared. The tools that work inside those containers are restricted by permission policies, the tool set and the environment's networking. In Claude Managed Agents (beta), those sandbox tools are `bash` and the file tools.